**A login is needed but no form shows up**

During a Claude in Chrome task, a user may reach a sign-in page and find that Claude Desktop offers nowhere to enter credentials. The right response is to log in directly on the site and to keep the password out of the chat. The situation can occur because the secure sign-in form, the Claude Desktop form through which the browser fills in a password or one-time code, covers only some sites.